**Q: I'm trying to make a PagerDuty key for Claude Tag, but the only option I see is "User Token." Am I blocked?**

You aren't blocked, but what you're seeing means your PagerDuty account isn't an admin. General-access API keys, the kind recommended for the Claude Tag connector, can be created only by someone with the PagerDuty Admin or Account Owner role. Everyone else sees only User Token keys.

A User Token key does work with the Claude Tag PagerDuty connector. The trade-off is that it inherits the permissions of the user it belongs to. If you'd rather follow the recommended setup, ask a PagerDuty Admin or the Account Owner to generate a general-access read-only key.